**Q: When the server sends a tool request to someone's computer in a remote session, how can I tell from the Compliance API transcript on what grounds it was allowed?**

Read `approval_basis` on the Control block (`type: "control"`) whose `subtype` is `remote_tool_call`, in the response of the "Retrieve remote session messages" endpoint. It has three listed values:

- `attested`: the server matched the call to an approval from the user's Claude app.
- `carried`: the request was sent as allowed on another basis, which does not show whether a person approved the call.
- `ask`: the request was not sent as allowed. This includes a request to decline a call or to say what became of it.

The field is null when the server sent the request as the session wrote it, and `decision` and `caller_permission_mode` are then null too. More values may be added.